# Connecting the MCP Inspector CLI from a Server Card

An MCP Server Card (SEP-2127) is a JSON document, served at `<mcp-url>/server-card`, that describes a remote server's URL, headers and protocol versions. The MCP Inspector CLI uses cards in two ways: it connects from one with `--server-card`, and it checks how one is hosted with `--method server-card/check`.

`--server-card <url>` saves you from copying a URL and headers by hand. It accepts the card's own URL, or an MCP endpoint URL, in which case the CLI tries the reserved `<url>/server-card` location. Discovery from a domain's AI Catalog is not available for connecting, since picking a catalog entry requires the web client's picker.

A card's remote, the connection it describes, can declare inputs, and two flags supply them:

```bash
mcp-inspector --cli --server-card https://example.com/mcp/server-card \
  --header "X-Api-Key: $API_KEY" --card-var region=eu --method tools/list
```

- `--header "<name>: <value>"` fills a header that the card leaves for you. The name is matched without regard to case.
- `--card-var <key>=<value>`, which can be repeated, fills the rest: `{var}` templates in the URL and variables inside headers whose value the card fixes.

`--header` also works beyond the declared inputs. A header the card never mentions is sent anyway. One that shares its name with a fixed header replaces it, and the CLI then stops asking for that header's template variables.

Some cards list more than one remote. By default the first is used. Passing `--transport http` or `--transport sse` selects the first remote of that type, and the run exits `1` when the card has no remote of that type.